Before a budget meeting, the technical lead of an audiobook production studio must explain what changes if the studio calls Claude through its cloud provider instead of calling Anthropic directly. A slide currently says "same thing, different URL."

The two routes differ in billing, access control, and features. The first-party Claude API at `https://api.anthropic.com` gives direct access to the latest models and features, with billing and support from Anthropic. Cloud platform APIs on AWS, Google Cloud, and Microsoft Azure instead plug into the provider's billing and its IAM (identity and access management), and requests use that platform's own credentials.

Features are the part the slide misses most. What is available, and when it becomes available, varies from one cloud platform to another. The lead should list the features the studio relies on and confirm each one on the chosen platform's page.